The callback handler of an online auction house throws away the authorization code after any failed exchange and sends the bidder back to the start. Today's failure is `unauthorized_client`: a bidder approved a Claude account login that requested `offline_access`, and an admin disabled **Offline access** moments later.

For signing in with Claude, which is a Beta Service with behavior that can change, this refusal doesn't use up the code. The fix is to turn **Offline access** back on from the app's **Permissions** tab and send the same code to `https://auth.claude.com/v1/oauth/token` again before it expires. The bidder doesn't have to approve a second time if the retry lands in that window.

That recovery covers only this cause. When a code exchange returns `unauthorized_client` for any other reason, the developer should contact their Anthropic account team.